`Beta`-prefixed event and delta classes belong to Claude API streams opened through `->beta->messages` in the Anthropic PHP SDK. They live in the `Anthropic\Beta\Messages` namespace. The unprefixed classes, such as `Anthropic\Messages\RawContentBlockDeltaEvent` and `Anthropic\Messages\TextDelta`, are the ones used with `$client->messages`. A loop over a beta stream therefore imports its classes from `Anthropic\Beta\Messages` and uses the prefixed names in its `instanceof` checks.